Late on a release night, an engineer for a parking-meter payment app is at a terminal and wants a quick look at what an agent session has mounted. Writing a throwaway script for a single lookup feels like too much.

Claude Managed Agents offers a command-line route. The `ant` CLI lists a session's resources, including its mounted GitHub repositories, with this command:

```
ant beta:sessions:resources list
```

It corresponds to the REST call `GET /v1/sessions/{session_id}/resources`. Each resource in the listing has an `id`, the value used for updates such as rotating a repository's authorization token. GitHub access in Managed Agents is in beta on every model and requires the `managed-agents-2026-04-01` header. If the listing shows the wrong repositories, the remedy is a new session, since repositories remain attached for a session's lifetime.